**Local validation and remote validation, side by side**

Local validation is the schema check that the Claude Java SDK runs when `outputConfig(Class<T>)` derives a structured outputs schema from a class. It happens without sending a request. Remote validation is the Claude API's own check of the JSON schema, made when the request arrives. The two can reach different verdicts: with an outdated SDK version, the local check might turn down a schema that the API accepts.

```java
// The SDK validates the derived schema at this call
.outputConfig(BookList.class)
```